A youth soccer coach has a long recording of Saturday's match and wants a half-minute version of the best moments to show at the team dinner.

The Claude marketplace listing for the Adobe for Creativity plugin includes a use for this, worded as "Quick Cut your videos." The prompt that it suggests is "Create a 30-second highlight reel from this video." That sentence gives the target length, 30 seconds, and the type of result, a highlight reel, which is what the coach has in mind.

Video is one of the plugin's four stated areas: it brings together Adobe Creative Cloud tools for images, vectors, design, and video. The listing treats resizing as a separate video use, with its own example prompt, "Resize this video for YouTube shorts."